**Q: How do I pull only the "Anthropic looked at our data" entries out of the Compliance API?**

Filter the Compliance API Activity Feed by activity type. With Access Transparency enabled, each human view of your covered content by Anthropic personnel arrives on that feed with the type `anthropic_access`. Pass that value in the `activity_types[]` query parameter, as in this curl request:

```bash
curl --fail-with-body -sS -G \
  "https://api.anthropic.com/v1/compliance/activities" \
  --data-urlencode "activity_types[]=anthropic_access" \
  --data-urlencode "limit=50" \
  -H "x-api-key: $ANTHROPIC_COMPLIANCE_ACCESS_KEY" \
  -H "anthropic-version: 2026-10-21"
```

The request authenticates with a Compliance Access Key in the `x-api-key` header and sets `limit` to 50. The Compliance API has to be on for you to read the events.